**Input schema checks on MCP tools in Claude Code**

Claude Code's input schema check runs while it loads the tools of a Model Context Protocol (MCP) server, and it tests two rules that the API enforces. First, each top-level property name must be 1 to 64 characters long and contain only ASCII letters, digits, `_`, `.`, and `-`. Second, the schema must be valid against the JSON Schema draft 2020-12 meta-schema, a test skipped for schemas declaring another dialect. A tool that breaks either rule is excluded, and the server's other tools are unaffected. No exclusion happens while feature flag fetching is on but the flags haven't arrived.